Two screens in a payroll-reconciliation product need different levels of detail from Claude Sonnet 5.6. The customer screen should show brief status notes as the agent works through its tools. The internal screen for support engineers should also show a digest of the model's reasoning.

The `display` setting in the thinking configuration covers both. For customers, `"updates"` returns only a summary of each progress update, the note the model writes between tool calls. It requires the `thinking-display-updates-2026-08-18` beta header:

```json
"thinking": { "type": "adaptive", "display": "updates" }
```

For engineers, `"summarized"` returns summaries of the reasoning along with the progress updates:

```json
"thinking": { "type": "adaptive", "display": "summarized" }
```

Claude Sonnet 4.6, Sonnet 4.5, Sonnet 4 and Haiku 4.5 use `"summarized"` as their default. Claude Sonnet 5.6 returns `thinking` blocks with no text unless `display` is set, so code migrated from those models has to request it.